An IT director at a hotel group wants every extension in Claude Desktop switched off across the organization while her team rethinks its tooling. Her first plan is to delete each approved extension from the list by hand.

Because the group is on the Enterprise plan, one option covers this. Under the switch for the desktop extension allowlist (the organization's list of permitted extensions), an Owner or Primary Owner can choose "Block all desktop extensions". It turns off installed desktop extensions, even those on the allowlist, and it stops new installs. The allowlist switch is in Claude Desktop under Organization settings > Connectors, on the "Desktop" tab. The allowlist itself is available on Team and Enterprise plans, while this blocking option is offered on the Enterprise plan.